**Briefing: List User Activity in the Claude API**

The Claude API reference has a part devoted to organization analytics, and one of its pages is titled Users. That page, at `https://platform.claude.com/docs/en/api/organization/analytics/users`, documents an endpoint named List User Activity. An endpoint is a pairing of an HTTP method with a URL path that a client calls to perform one operation.

For List User Activity, the method is `GET` and the path is `/v1/organizations/analytics/users`:

```
GET /v1/organizations/analytics/users
```

Anthropic's reference describes the operation in one sentence: "Get per-user activity for a given day, with cursor-based pagination." That sentence settles three points.

The unit of reporting is the user. Activity comes back broken out per user, which matches the final path segment, `users`.

The time span is a day. The endpoint reports on a given day, so the per-user activity it returns belongs to that day.

The results are paginated with a cursor. Pagination means that a list is delivered in portions, called pages. In cursor-based pagination, a marker called a cursor records the client's position in the list, and the client uses it to ask for the portion that follows.

One spelling detail is easy to miss. The documentation URL uses the singular `organization`, while the API path uses the plural `organizations`.